Claude Code, which supports terminal-based coding workflows, is included in the Claude Max plan. Max is Anthropic's paid plan for individual consumers who work with Claude frequently, and it covers Claude Code under one unified subscription. A Max subscriber can therefore do coding work from the terminal on the same plan they use for their other work with Claude.